`AllowClaudePlatformOnAWSDescribe` holds `kms:DescribeKey` on its own in the sample customer-managed encryption key (CMEK) policy for Claude Platform on AWS. Its only condition is `ArnLike` on `aws:SourceArn`:

```json
{
  "Sid": "AllowClaudePlatformOnAWSDescribe",
  "Effect": "Allow",
  "Principal": {
    "Service": "aws-external-anthropic.amazonaws.com"
  },
  "Action": "kms:DescribeKey",
  "Resource": "*",
  "Condition": {
    "ArnLike": {
      "aws:SourceArn": "arn:aws:aws-external-anthropic:*:<AWS_ACCOUNT_ID>:workspace/*"
    }
  }
}
```

Another statement, `AccountRootAdmin`, gives `kms:*` to `arn:aws:iam::<AWS_ACCOUNT_ID>:root`. Everywhere it appears, `<AWS_ACCOUNT_ID>` means the AWS account that hosts your organization.